# Worked example: an srt-proxy allow verdict with a credential

In Anthropic Sandbox Runtime, `srt-proxy` forwards a request only when a separate process, the decider, allows it. Suppose request 7 was read inside a TLS-terminated tunnel and the client sent `X_API_Key` and `Cookie` headers. The decider answers:

```json
{"t":"verdict","id":7,"action":"allow",
 "setHeaders":{"x-tenant":["a"]},"removeHeaders":["x-api-key"],
 "cred":"api","credential":"<1-8 KiB of printable ASCII, no spaces>"}
```

**Header edits.** The proxy removes the names in `removeHeaders` and sets those in `setHeaders`. Matching ignores case and counts `-`, `_` and `.` as one character, so `x-api-key` catches `X_API_Key`. Framing headers could not have appeared in either field: `host`, `content-length`, `transfer-encoding`, `connection`, `upgrade`, `te`, `trailer`, `keep-alive` and `proxy-connection`.

**The credential.** A credential header can be set only through `cred` and `credential`, which are sent together or not at all. `cred` is the class, here `api`, and the value holds for this request alone. Before it is added, the client's `authorization`, `proxy-authorization`, `cookie` and `x-api-key` headers are removed in any spelling, so `Cookie` is dropped even though `removeHeaders` never named it.

**The header that goes out** depends on the class:

| Case | Result |
| --- | --- |
| Ordinary class | `Authorization: Bearer <value>` |
| Class named in `--basic-credential-class` | `Authorization: Basic <value>`, with the value as base64 of `user:password` |
| Class `github` for `github.com` | HTTP Basic with the user `x-access-token` |

**With a parent proxy.** If srt-proxy was started with `--parent-proxy`, a parent that decrypts traffic sees this credential. Both hops have their certificates verified, so `NODE_EXTRA_CA_CERTS` has to contain any private authority that the parent uses for its listener or for decryption. Blocking private addresses is the parent's job as well, since srt-proxy hands it the host's name without resolving or checking it.